A FastAPI lifespan gives a Python webhook handler for self-hosted Claude Managed Agents workers (beta) a shutdown hook: the code after `yield`. uvicorn runs that ASGI hook on SIGTERM, which makes it a suitable spot to await the handler's `shutdown()` function, the one that cancels in-flight work:

```python
# in the lifespan, after `yield`
await shutdown()
```

uvicorn lets open requests finish before the hook runs. Set `--timeout-graceful-shutdown` so that this wait has a bound.